Some Claude Code sessions belong to a Claude Console organization, which is governed by an agreement and settings of its own. For that reason they are not eligible for the HIPAA configuration, which depends on a Claude Enterprise sign-in and a direct Claude API connection. Developers can continue working in them without the configuration. The sessions in question are those that use a Claude Console API key or federation credentials.